A slide for an e-bike firmware team claims Claude Code's edits have a "900% success rate." The intern who made it divided 45 accepted proposals by 5 rejected ones.

The Claude Code Analytics API reports, under `tool_actions`, how many proposals users accepted and rejected for the Edit, MultiEdit, Write, and NotebookEdit tools. The acceptance rate is `accepted / (accepted + rejected)`, calculated separately for each tool type. For the intern's edit tool figures, that is 45 / 50, or 90 percent.

In Python, for one response record:

```python
for tool, counts in record["tool_actions"].items():
    total = counts["accepted"] + counts["rejected"]
    if total:
        print(tool, counts["accepted"] / total)
```

The keys are `edit_tool`, `multi_edit_tool`, `write_tool`, and `notebook_edit_tool`. Because an actor can have several records for one day, add up the accepted and rejected counts across them before dividing to get that actor's daily rate.